`await anthropic.beta.messages.toolRunner(...)` evaluates to the final message of a tool-assisted request in the Anthropic TypeScript SDK. The call takes `model`, `max_tokens`, `messages` and `tools`, and the output is found in the `content` property of the result. Note the path: the method sits under `beta.messages`, since it is a beta feature of this Claude API client.

```typescript
import { betaZodTool } from "@anthropic-ai/sdk/helpers/beta/zod";
import { z } from "zod";

const anthropic = new Anthropic();

const weatherTool = betaZodTool({
  name: "get_weather",
  inputSchema: z.object({ location: z.string() }),
  description: "Get the current weather in a given location",
  run: (input) => `The weather in ${input.location} is foggy and 60°F`
});

const finalMessage = await anthropic.beta.messages.toolRunner({
  model: "claude-opus-5-6",
  max_tokens: 1000,
  messages: [{ role: "user", content: "What is the weather in San Francisco?" }],
  tools: [weatherTool]
});

console.log(finalMessage.content);
```